# Formatting Review Checklist for the Earnings Update DOCX

A reviewer checking a Word report drafted with the earnings-analysis skill (earnings-reviewer plugin, Anthropic's financial-services GitHub repository) can test it against the formatting requirements in the skill's report-structure template. Each question below should get a yes.

**Page 1**
- Is the rating clear, in a form such as MAINTAIN OUTPERFORM or RAISE TO BUY?
- Does the updated price target stand out prominently?
- Is there a summary table that sets old estimates beside new ones?
- Are there three or four bullets, each a paragraph long and each using the ■ character?

**Every table**
- Does a source line sit at the bottom?
- Are the column headers clear?
- Are the header rows shaded?

**Every chart**
- Is there a caption above it in the form "Figure X - [Title]"?
- Is there a line below it in the form "Source: [Source]"?
- Does the styling look professional?

**Period labels**
- Do actual results carry the suffix A, as in Q3'24A?
- Do estimates carry the suffix E, as in Q4'24E?

**Links**
- Is every URL a clickable Word hyperlink, with none left as plain text?
- Does each link appear as blue, underlined text that opens on Ctrl+Click?
- Is the display text meaningful, rather than the raw URL?
- Does each source citation have a clickable link wherever one applies?

The template marks the hyperlink requirements with three stars (⭐⭐⭐), the only formatting heading it flags that way.